**"Too many values to unpack." I pasted the evaluation version of Anthropic's Python ticket classifier over the production one and my caller broke. Aren't they interchangeable?**

They share the name `classify_support_request`, but their inputs and outputs differ. The deployed function in Anthropic's ticket routing guide accepts the ticket text alone and returns two values. The evaluation function adds a second argument, `actual_intent`, which is the known category from your test cases, and it returns four values.

```python
# Deployed version
summary, intent = classify_support_request(ticket_contents)

# Evaluation version
summary, intent, correct, usage = classify_support_request(
    ticket_contents, actual_intent
)
```

`correct` tells you whether Claude's predicted intent matched `actual_intent`, and `usage` carries the token statistics of the Claude API call, from which you calculate cost. Restore the two-value version for live routing, or update the caller to receive all four values when scoring tests.